A restricted compliance configuration, of which zero data retention is one example, splits Claude Tag API requests by HTTP method. The API (beta, Claude Enterprise organizations only) refuses every `POST` with the `403` code `compliance_configuration_restricted`, but it continues to accept `DELETE`. One removal rule is also different: an organization with this configuration can remove a channel while Claude is on in it, which other organizations can't do.